**Q: I'm new to open source and was reading through anthropics/claude-code-playground. What does the "pledge" at the top of its code of conduct actually promise, and who makes it?**

Members, contributors and leaders of the community make the pledge, and it has two parts. First, they pledge to make participation a harassment-free experience for everyone. The Code of Conduct of anthropics/claude-code-playground says this holds regardless of age, body size, visible or invisible disability, ethnicity, sex characteristics, gender identity and expression, level of experience, education, socio-economic status, nationality, personal appearance, race, caste, color, religion, or sexual identity and orientation. Second, they pledge to act and interact in ways that contribute to "an open, welcoming, diverse, inclusive, and healthy community."